# Interview practice: four questions on MCP in Claude Platform

**1. What does the MCP connector spare a developer from building?**

A strong answer names the client. The MCP connector lets the Messages API connect straight to remote Model Context Protocol (MCP) servers and hand their tools to Claude, so no separate MCP client has to be implemented. A careful candidate adds the limit: the MCP specification has a wider feature set, and the connector currently supports tool calls only.

**2. A team uses both the Messages API and Managed Agents. Do MCP credentials go in the same place?**

No. In the Messages API, every request passes `mcp_servers` together with a matching `mcp_toolset` in `tools`, and an OAuth token, when the server needs one, sits in that server's `authorization_token` field. In Managed Agents, MCP servers are declared on the agent, and each session supplies credentials by referencing a vault. That arrangement keeps secrets out of the agent definition.

**3. Where is the MCP connector offered, and how mature is it?**

Four platforms offer it: the Claude API, Claude Platform on AWS, Claude Models on Google Cloud (Anthropic managed) and Microsoft Foundry. Its status is beta on all four, so choosing a different one of them does not change the status.

**4. A product needs tools from two services, and one tool returns screenshots. Does the connector cover this?**

Yes, on both counts. One Messages API request can connect to multiple MCP servers, and the connector can get images such as screenshots and charts from MCP tools. Each of the two services gets its own entry in `mcp_servers`.